**How long a federated JWT may span from `iat` to `exp`**

One hour, or 3600 seconds, is the default limit on the gap from `iat` to `exp` in a JWT assertion used for workload identity federation on the Claude API. An organization can set the limit per OIDC issuer anywhere from 1 second up to 176400 seconds, which is 49 hours. Both claims have to be present, and an assertion lacking `iat` gets rejected. The limit is configured through `max_jwt_lifetime_seconds` in the Create Federation Issuer request.